**Q: I remember the Anthropic and Microsoft webinar on MCP in VS Code showing GitHub Copilot actually running on Claude. Have I got that right?**

Yes. The webinar "Building the future of AI coding with MCP in VS Code and Claude," available on demand on claude.com, includes a live demo of GitHub Copilot's agent mode powered by Claude. MCP integrations are part of that demonstration: the webinar's page lists it as a "Live demo of GitHub Copilot agent mode with Claude and MCP integrations." The demo sits alongside the webinar's other topics, which include the MCP ecosystem and building effective MCP servers. Its featured speakers come from both Anthropic and Microsoft.